# Questions and answers: beta values and error codes in the Anthropic PHP SDK

**Which beta lets MCP tools return images?**
Send `mcp-client-2026-11-21` in place of earlier MCP (Model Context Protocol) beta headers. The Anthropic PHP SDK added images in MCP tool results in 1.23.0 (2026-12-18). With that change, the content items of `mcp_tool_result` in the beta types became text or image blocks, and code written for text only must look at each item's type.

**Which beta continues a response that stopped at a limit?**
That is `resumption-2026-10-08`, sent with `resumption` enabled. Support arrived in 1.25.0 (2026-12-22).

**What controls how long the server works on a request?**
The parameter is `server_timeout_minutes`, added in 1.25.0 together with resumption.

**Is `ce-plugins-2026-09-01` still required?**
No. The API no longer needs it, and the SDK's beta plugins methods stopped sending it in 1.21.0 (2026-12-14), when plugins and plugin marketplaces gained support outside beta.

**Which new error codes mention MCP servers?**
Two of them do. `mcp_server_name_invalid` was added in 1.21.0, and `organization_mcp_servers_disabled` in 1.23.0.

**What other codes came with these releases?**
Version 1.23.0 also added `organization_media_urls_disabled` and `schema_compilation_rate_limit_exceeded`. Version 1.24.0 (2026-12-21) added `cmek_not_approved`, which belongs to message creation.

**How should an error handler be updated?**
List the codes it already names and compare that list with the five above. A project going from 1.20.0 to 1.25.0 crosses all three of the releases that introduced them.